The Haiku coding system prompt block for the Claude API's beta advisor tool carries a retrieval penalty. It is written to make a Claude Haiku 4.5 executor consult the advisor model more, and a close variant scored roughly 4 percentage points lower in accuracy than the built-in default on an internal browse-comprehension benchmark (n = 1,266). If a workload combines coding with substantial lookup or retrieval, keep Anthropic's standard suggested blocks, or gate the swap on a workload-type signal you already compute, using the Haiku block only when that signal indicates coding.